For RNA velocity analysis, which estimates the future state of cells, Anthropic's knowledge-work-plugins GitHub repository offers guidance built on veloVI, presented there as a deep learning approach that improves upon traditional velocity methods. The Python workflow depends on `scvi`, on `scvelo` imported as `scv`, on `scanpy` imported as `sc`, and on `numpy` imported as `np`. This guidance sits in the bio-research plugin, inside its scvi-tools skill, in the reference file named `rna_velocity_velovi.md`.